# Design note: rerun, reimport, remove first, or export again

Recovering from an incomplete import in Claude Desktop for Claude for Government means repeating a step, but which step depends on the cause.

**Rerun.** The import from Claude for Government Web can be repeated on this computer or another one, and it skips conversations that are already present. The same skipping applies when the disk fills during an import: clear space and start again. A rerun delivers only what the web app held, never your later Claude Desktop work.

**Reimport the same zip file.** A zip file exported from another computer may produce "Not allowed by your organization" for a kind of data that your organization blocks. If you need it, have your administrator allow it, restart Claude Desktop, import the same file, and click **Import as my own**.

**Remove, then reimport.** Choosing **Import sessions only** brings sessions without memory, skills, or project files. Provided you still have the zip file, remove the **Claude Desktop export** import, import the file again, and choose **Import as my own**. Removing has a cost: whatever you've added to those sessions since is deleted. Not removing has another: the missing data arrives, but conversations or projects from the web app import can show up twice.

**Export again.** Local MCP servers that are missing and unmentioned on the import's last screen weren't allowed by your organization when you exported. The old file won't supply them. After your administrator allows them, restart Claude Desktop on the old and new computers, export again, and import the new zip file.